One Kubernetes deployment, one Docker Compose deployment with an extra host, and an outbound forward proxy all sit between Claude and a mineral survey firm's drill-core database. Asked for certificate fingerprints, the engineer doesn't know how many to gather.

After a setup token is revoked on a Claude Enterprise MCP tunnel, the fingerprint of each install's certificate authority (CA) is printed for comparison with **Certificates** on the tunnel's page. Each install is addressed individually. A Helm install is identified by its own name and cluster context, and a Docker Compose install by its own deployment directory. Stopped installs are included.

Two items add nothing to the list. A host added to a Docker Compose install uses its first host's CA, so it has no separate one. The forward proxy's CA isn't expected in the comparison either, and its absence from **Certificates** is normal.